**Q: Merchant agents in the Claude commerce blueprint are for internal store operations, not for shoppers. Correct?**

Correct. In Anthropic's open blueprint for commerce agents on Claude, merchant agents are internal agents that run store operations so merchants can question performance. Shoppers are served by the blueprint's other agent type, the consumer agent. The merchant agent has five listed skills: sales analytics and insights, catalog and inventory management, promotions, campaign management, and personalization and memory. Personalization and memory is the one skill name that appears on both the merchant list and the consumer list.